**Two refusals that point to an admin setting**

Mei handles IT questions for an architecture firm. Two employees report that Claude won't answer in their small Slack conversations, and each sends her different wording.

Both messages come from Claude Tag in a group DM, a Slack direct message among several people.

The first employee saw "Claude is disabled in this channel." That reply means an admin turned Claude off for the workspace. The step is to ask the admin about turning Claude on for the workspace.

The second employee saw "This workspace only lets people with a connected Claude account work with me." Only the sender can see this notice, so others in the group DM couldn't confirm it. It means an admin restricted who can use Claude. The employee should connect a Claude account and then send the message again.